**The legal hold in the Litigation Counsel plugin**

A legal hold is a notice telling named people (custodians) to preserve documents and communications potentially relevant to a dispute. The Litigation Counsel plugin (`litigation-legal`) in Anthropic's GitHub repository anthropics/claude-for-legal handles these notices through its `legal-hold` skill, invoked as `/legal-hold`. The skill issues, refreshes, releases or reports on holds. It drafts the notice as a .docx, updates the `legal_hold` fields in the matter log `_log.yaml`, and calendars the next refresh.

The skill describes a legal hold as "the most mechanical high-stakes document in-house counsel writes." Its reasoning is that the notice itself is templated, so the failure modes are operational. A hold can be issued too late, scoped too narrowly, never refreshed, or never released. The skill therefore covers four phases: issue, refresh, (release) and track.

The command's arguments are:

```
[slug] [--issue | --refresh | --release | --status]
```

The slug identifies a matter. With no flag, the skill prompts the user. Passing `--status` without a slug makes it read `_log.yaml` and produce a hold report across the whole portfolio.

The law behind the notice is not uniform. According to the skill, preservation duties vary materially by forum. Federal common law (via Zubulake, Residential Funding and Rule 37(e)) differs from state practice, and states differ from each other on trigger timing, scope, sanctions and spoliation remedies. In some matters, regulatory preservation obligations such as SEC Rule 17a-4 and HIPAA overlay the civil rules. The trigger, scope and sanctions exposure cited in a draft are a starting-point read for the matter's forum, and they are to be confirmed with counsel before a hold is issued, refreshed or released.